**I said yes to public release of my Anthropic Interviewer transcript and now I've changed my mind. If I request deletion, is it gone everywhere?**

Anthropic can't promise that. For sessions of Anthropic Interviewer, its research survey tool on consumer products, completed on or after September 29, 2026, a deletion request leads Anthropic to delete your transcript from its internal stores. Because you consented to public release, Anthropic also removes it from its public repository. What Anthropic cannot guarantee is that every copy disappears. During the period between the transcript's release and its removal, other people may have accessed it in the public repository and made copies of their own.